**`build_manifest.py`**

`build_manifest.py` is an optional script in the knowledge-wiki quickstart (anthropics/claude-quickstarts) that refreshes the manifests of its corpus tiers, the selectable document sets, from EDGAR. It rewrites the manifests for `quickstart`, `mini`, `standard` and `full`, and it never rewrites `core`. Anyone who uses it should run it before `fetch_data_room.py`, not after. Skipping it is fine, because all five manifests ship with the quickstart folder and nothing else is needed before the fetch.